# Worked example: sizing Claude apps gateway replicas

A platform team runs a Claude apps gateway and wants to know how much traffic one replica can carry before requests start to queue.

**The constraint.** Out of the box, a replica keeps at most 256 requests going upstream simultaneously. A streamed response counts as one of the 256 from start to end of the stream, so long streams use up the limit faster.

**The estimate.** The rate that fills a replica is roughly:

request rate ≈ limit ÷ average seconds a request stays open

With an average of 10 seconds, 256 ÷ 10 gives about 26 requests a second. The team measures its own average at 20 seconds, which lowers the figure to about 13 a second. At a peak of 40 requests a second, three replicas fall just short (about 38 a second together), so the team plans for four.

**Memory.** Staying at 256 does not cap memory. An open request holds memory in the gateway process while streaming and also while waiting for a slot, because a waiting request keeps its request body. The team therefore sizes container memory for all requests open at peak, queued ones included. Undersizing is costly: a replica that exhausts its memory is killed, and all the streams it was holding are dropped.

**Autoscaling.** The team scales on CPU, and a replica at its limit queues requests without setting off a scale-out. They note the CPU level their replicas show when the `client requests are open` warning is logged, which happens while open requests exceed the limit, and set the autoscaler's target under that level.